**When rephrasing isn't enough after a refusal**

Rewording the last message is one way forward after Claude returns `stop_reason: "refusal"` on a message thread (beta Messages API feature). It doesn't remove a problem message that was queued earlier. The SDK thread helper withdraws only what was passed to the refused call. Anything supplied at helper creation or queued with `thread.append(...)` (`thread.Append(...)` in C# and Go, `$thread->append(...)` in PHP) remains staged and is sent in the next create request. To get rid of such a message, take the helper's params (`thread.params` in Python) and start another thread without it.